When a Managed Agents job needs no extra hosts, package managers or MCP servers, its cloud environment can use limited networking with nothing added. A job that does need one of them gets the matching setting, `allowed_hosts`, `allow_package_managers` or `allow_mcp_servers`, and no others. The beta `anthropics/anthropic` Terraform provider expresses the minimal form as an empty `limited` object inside an `anthropic_beta_environment` resource.

```hcl
resource "anthropic_beta_environment" "dev" {
  name = "my-dev-env"
  config = {
    cloud = {
      networking = { limited = {} }
    }
  }
}
```